The expected response formats in the sample REST API prompt of Anthropic's guide "Scaling agentic coding across your organization" show Claude Code the exact JSON shapes wanted. A success response holds `success: true`, `data` and `message`. An error response holds `success: false` and an `error` object with `code`, `message` and a `details` array of `field`/`message` pairs.

```
// Success response format:
{
  "success": true,
  "data": {...},
  "message": "Operation completed successfully"
}

// Error response format:
{
  "success": false,
  "error": {
    "code": "VALIDATION_ERROR",
    "message": "Invalid input provided",
    "details": [
      {
        "field": "email",
        "message": "Email format is invalid"
      }
    ]
  }
}
```